A deploy script at a water utility has called the leak-report agent server with the shared key for months. Now staff are moving to company logins, and the script's owner wonders whether it will break or lose permissions.

It will do neither. On a self-hosted Claude Managed Agents server, the server API key stays valid after single sign-on is enabled, and its access equals that of the `admin` role: it sees and changes everything.

Staff who call with a token from the identity provider get one of three built-in roles, `admin`, `developer`, or `user`, chosen from the groups in that token. When a token's groups match several entries, the highest matching role wins. An engineer whose groups map to both `user` and `developer` is therefore treated as `developer`, and one who also matches an `admin` entry is an administrator.